**Briefing: what Skill 8 of scientific-problem-selection delivers**

*Purpose.* "Skill 8: Integration and Synthesis" is the final individual skill within scientific-problem-selection, one of the skills of the Bio-Research plugin in the anthropics/knowledge-work-plugins repository on GitHub. Its job is to combine the results of all earlier skills into a coherent project plan and communication strategy, packaged to show thoughtful problem selection and rigorous planning.

*Deliverable.* The output is called the Complete Project Package and consists of three documents:

1. An Integrated Project Plan of 4-6 pages, including a timeline, milestones and resource requirements.
2. Communication Materials: a 3-slide presentation, a 1-page summary, an elevator pitch script and talking points for different audiences.
3. Living Documents, a set of four items kept in use during the project.

*Upkeep.* Each living document has its own trigger. The decision tree is updated regularly and the risk assessment is reviewed quarterly. A crisis is the time to consult the adversity playbook, and being stuck is the time to revisit the parameter strategy.

*Principles.* Skill 8 lists seven:

- Integration, Not Duplication: each skill output serves a purpose in the whole.
- Story Over Catalog: communicate choices, not just facts.
- Passion Matters: authentic enthusiasm is persuasive.
- Living Plan: the plan evolves and is revisited quarterly.
- Alignment: project, values and career fit together.
- Preparation: contingencies have been thought through.
- Communication: the researcher can pitch the project clearly to anyone.